**Connected workspaces: deleting a workspace's Claude Tag data**

**Connected workspaces**, on the **Slack** page, is where a Slack workspace or Enterprise Grid is disconnected, which deletes the workspace's Claude Tag data. To reach it, go to `claude.ai/admin-settings/claude-tag`, open the **Channels** tab under **Claude's access**, and select the **Slack** row. Uninstalling the app from the workspace in Slack is the alternative, but on Enterprise Grid it doesn't always delete the data. After a disconnect, bundles, routines from one-to-one direct messages, and Claude's posts in Slack remain, and re-pairing the same workspace within a few minutes can cancel the deletion.